**Project and workspace in the path on Google Cloud (Anthropic managed)**

To size a Claude message in tokens on the Anthropic managed Google Cloud option, the caller writes both the Google Cloud project and the workspace ID into the URL itself. The shell variables `$ANTHROPIC_GOOGLE_CLOUD_PROJECT` and `$ANTHROPIC_GOOGLE_CLOUD_WORKSPACE_ID` stand for those values, and the location segment is `global`. Sent as a POST, the request reaches the beta count_tokens endpoint on `claude.googleapis.com`:

```bash
curl https://claude.googleapis.com/v1/projects/$ANTHROPIC_GOOGLE_CLOUD_PROJECT/locations/global/workspaces/$ANTHROPIC_GOOGLE_CLOUD_WORKSPACE_ID/invoke/v1/messages/count_tokens \
    -H 'Content-Type: application/json' \
    -H 'anthropic-version: 2026-10-21' \
    -H "Authorization: Bearer $(gcloud auth application-default print-access-token)" \
    -d '{"messages": [{"content": "Hello, world", "role": "user"}], "model": "claude-opus-5-5"}'
```